Prompt caching and threshold compaction (Claude Messages API beta `compact-2026-01-12`) interact at the moment a summary replaces older context. The summary is new content that has to be written to the cache, and without additional breakpoints a cached system prompt is invalidated and re-cached with it. A `cache_control` breakpoint at the end of the system prompt keeps the two apart: the prompt is read from cache, only the summary becomes a new entry, and long prompts stay cached across multiple compactions.